**Checking a pull request that adds a Managed Agents vault**

A reviewer looking at a new vault definition should find only a `display_name` and perhaps metadata. Any credential in the diff is a mistake, because this kind of file defines the container alone and never what is stored in it. The file, for example `vaults/team.yaml`, is synced to the Claude API by `ant apply`, the recommended flow for Managed Agents resources in Anthropic's `ant` CLI, version 2.18.0 or newer.